**Porting a script from hosted Managed Agents to our own server. Keep sending my Claude API key?**

Swap it for the server API key. In self-hosted Claude Managed Agents, that key authenticates requests to your server, and it plays the role that a Claude API key plays with the hosted service that Anthropic runs. Setup of the server generates it. Your server has the same API as the hosted service, so the SDK and the `ant` CLI work with it, although some features exist only on the hosted service. A Claude API key may still appear in the deployment as the inference credential for the server's model calls, but the server holds that one and your script doesn't need it.